# Pre-departure checklist for unattended Claude Code runs

Two Claude Code mechanisms covered here work with nobody watching: cloud scheduled tasks, which can run while your laptop is closed, and `claude -p`, which runs one prompt and exits. Go through the matching list before walking away.

**Cloud scheduled tasks**

- Confirm that you have a claude.ai login. The `/schedule` command in the CLI, which sets up the task on a timer, needs that login instead of an API key.
- Decide whether a timer is enough. If a GitHub event should start the task, ask Claude to add that trigger. If an API call should start it, add the trigger at claude.ai/code/routines.
- Guard `main` with a GitHub branch rule, and make sure it is one the task is unable to bypass.
- Watch the first few runs of a new task. Trust it unattended only after that.

**Scripted runs in a worktree**

A worktree is a fresh git checkout that keeps one run's edits apart from other work. A `claude -p --worktree` run exits without asking what to do with it, so plan to remove it yourself:

```bash
git worktree remove <path>
```

Should git decline because the worktree is locked, run this first and then retry:

```bash
git worktree unlock <path>
```

**Runs that stop short**

Current Claude models usually continue through an agreed task. For runs nobody is watching, `/goal` or a `Stop` hook can send Claude back to work if one ends early.